**desk_agent's grading criteria by task type**

`desk_agent`, the auto-claims eval behind the Claude Cookbooks latency cookbook, grades its three task types by separate criteria. A letter needs the right template, the right "Pay After Acceptance" entry for the loss state, and the template's approved wording with the decision's figures filled in. A quote needs the right verdict and an amount within 50 cents. A pre-screen needs exactly the prior claims that count and the right score.